**Can Rillet's agents help close the books, and which tasks?**

Yes. Rillet, an agentic ERP (enterprise resource planning system) powered by Claude and listed on Claude Marketplace, lets you put AI agents to work on your close. The agents execute multi-step accounting workflows, and the listing gives their range as running from bank reconciliations and accruals to flux analysis, the examination of how account balances changed. This work comes with human review and approval. For example, an agent could carry out a bank reconciliation, and an accountant on your team would review and approve it.